Vendors should be held to the same security expectations as the software dependencies that agent infrastructure loads, Anthropic advises in "Zero Trust for AI Agents." In practice an organization asks its suppliers whether they scan their own code and what they are doing to prepare for accelerated exploit timelines. The guide places those questions within the organization's third-party risk management process.